To keep other local processes away from tunnels, credentials, TLS state and the decider that approves requests, the proxy exposes only one way in: the socket passed to it by its host. Decrypting a CONNECT tunnel adds no second entrance, because the TLS work happens in-process on that tunnel's own socket and the decrypted connection is handed to an HTTP server that never listens. This is one part of the security model of srt-proxy, the standalone proxy in Anthropic's Sandbox Runtime.